The discovery hold escalation triggers in the legal-response skill of Anthropic's legal plugin mark when a litigation hold notice should not come from a template. The skill lists seven:

- potential criminal liability
- a preservation scope that is unclear, disputed or potentially overbroad
- questions about whether certain data is within scope
- prior holds for the same or a related matter
- a hold that may significantly affect ongoing business operations
- a conflict with regulatory deletion requirements
- an objection to the hold scope from a custodian, a person who needs to preserve data